Dragging is difficult for a sales manager who works entirely from the keyboard, so he has been copying slides and deleting the originals to change their order. Claude Slides, the deck template for Claude artifacts that all plans include, offers a direct way to do it.

He presses F6 until he reaches the list of thumbnails, then uses the Left or Right arrow to get to the slide. Shift+F10 opens that slide's menu on Mac and Windows. On Windows the Menu key also works; some keyboards have it between the right Alt and Ctrl keys, and it opens the menu a right-click would. The menu includes "Duplicate slide," "Add slide after," "Move left," "Move right," "Skip slide," and "Delete slide." Choosing "Move left" or "Move right" is how slides are reordered from the keyboard.